`/workspace` volumes that belong to deleted sessions, or to sessions lost in a restore, can be removed permanently by an upgrade. The warning is for self-hosted Claude Managed Agents on Kubernetes when the starting release is 0.16.0 or earlier. Anything you want to keep from those volumes has to be copied out using your own Kubernetes tools, and the copy must happen while the old release is still running.